"Maybe it only shows up for the Primary Owner," guesses a developer at a film-festival organization. She wants programmers to search a private submissions server from claude.ai and can't find a switch that allows it. The Primary Owner can't find one either.

What she needs is an MCP tunnel, which adds a private Model Context Protocol (MCP) server to claude.ai as a custom connector. No role inside the organization can turn tunnels on, because Anthropic enables them for one organization at a time. They require the Claude Enterprise plan, and some compliance configurations, such as the HIPAA configuration, exclude them.

Asking the Anthropic account team is the only way in. The request should include the organization ID, shown under **Organization settings > Organization and access** at `https://claude.ai/admin-settings/organization`. Once access is granted, Owners see **Tunnels** in **Organization settings**.